A security team that wants to see Claude Cowork's tool calls, file access, and human approval decisions in its observability or SIEM (security information and event management) tools can have an owner stream Cowork events through OpenTelemetry. Audit logging for compliance purposes is a separate matter, and the event stream is no substitute for it. Owners on Team and Enterprise plans with separate Chat and Cowork options can set up this streaming.